**Q: So if two systems are wildly different, I just add the system as a covariate in one scVI model?**

No. The sysVI reference in the scvi-tools skill of Anthropic's bio-research plugin offers the covariate approach for moderate system effects, where a system is a technology, study or lab:

```python
scvi.model.SCVI.setup_anndata(
    adata,
    layer="counts",
    batch_key="sample",
    categorical_covariate_keys=["system", "technology_version"]
)

model = scvi.model.SCVI(adata, n_latent=30)
model.train()
```

For very different systems, its alternative to sysVI is to train a separate scVI model on each dataset and store each latent space:

```python
scvi.model.SCVI.setup_anndata(adata1, layer="counts", batch_key="sample")
model1 = scvi.model.SCVI(adata1)
model1.train()
adata1.obsm["X_scVI"] = model1.get_latent_representation()
```

The same is done for `adata2` with `model2`. The two latent spaces then need an additional alignment step with CCA or Harmony, which the reference mentions without giving code.